**We switched to a cheaper Claude model and total cost went up. How?**

Check your failure rate first. When a cheaper Claude model fails a task on the Claude API, you can pay three times over. The failed attempt still bills its tokens. The retry is billed next. After that comes whatever the failure costs downstream, in the parts of your system that depended on a correct result. Added together, those charges can outweigh the discount, which is how a lower per-token price turns into a higher total. Measure cost per completed task, with the failed attempts and retries counted, before deciding which model is the inexpensive one.